**Review questions for a Claude Code plugin skill**

A reviewer can assess a draft `SKILL.md`, the file that defines a skill, with questions taken from the example-skill template in the example-plugin of Anthropic's anthropics/claude-plugins-official repository.

*Does the description make activation clear?* The template wants the `description` field to indicate clearly when the skill should activate, and offers this as a good pattern:

```yaml
description: This skill should be used when the user asks to "specific phrase", "another phrase", mentions "keyword", or discusses topic-area.
```

The template's own description is a working instance. It says example-skill should be used when the user asks to "demonstrate skills", "show skill format" or "create a skill template", or discusses skill development patterns. Its body extends this to creating or understanding plugin skills and to needs for a skill template or reference.

*Does the content meet the five guidelines?*
- Clear purpose: is it stated what the skill helps with?
- When to use: are activation conditions defined?
- Structured guidance: is the information organized logically?
- Actionable instructions: are there concrete steps?
- Examples: are practical examples included where they would help?

*Does it follow the remaining best practices?*
- Is the skill confined to a single domain?
- If the skill is complex, are its reference materials placed in subdirectories?
- Has someone tested that the skill activates for the expected queries?
- Do its trigger conditions stay clear of those used by other skills? The template advises avoiding such overlap.